**Q: My Zoom Video SDK web app keeps failing right after users join, and I'm also shaky on signatures. Where does the Zoom plugin's Video SDK skill send me for help?**

The `build-zoom-video-sdk-app` skill in the Zoom plugin of Anthropic's knowledge-work-plugins repository has three pointers. For OAuth or signatures, it sends you to the `zoom-oauth` skill, which covers authentication flows. For pre-join diagnostics on the web, it recommends using `probe-sdk` before the Video SDK `join()` call to reduce first-minute failures. For troubleshooting generally, it advises working through its 5-Minute Runbook, the file `RUNBOOK.md`, before deep debugging. In your case, `zoom-oauth` addresses the signature questions and `probe-sdk` targets the early failures.